Short on time, a genetics teacher considers dropping the part of class where students talk about why the topic matters outside school, or shrinking it to one example on a slide. Anthropic's `k12-lesson-plan-creation` skill does not treat that part as optional enrichment. Its grades 9–12 science lessons include a 5-minute Science-Society Connection phase, which the skill describes as part of the NGSS vision for high school science. NGSS is the skill's default standards framework.

The phase is an explicit discussion of how the scientific understanding connects to a real-world decision, policy or ethical question. A non-negotiable for the band says these connections must be substantive, not tacked on. Students have to reason from the science to the social or ethical implication, so merely naming a "real-world connection" does not satisfy it.